# Troubleshooting: surprises in Inference hooks transcripts

These entries apply to the AI security server that a Claude Enterprise organization runs for Inference hooks. Anthropic posts a prompt frame, a JSON body with the conversation in `messages`, before inference starts and waits for a verdict.

**Long conversations reach the model without being inspected.**
Check the body size limits on your proxy and framework. Transcripts are never truncated, so a long conversation with large attachments makes a large request. The model's context window keeps bodies under about 10 MB in practice, and the protocol permits as much as 64 MiB. By comparison, nginx `client_max_body_size` defaults to 1 MB and Express `express.json()` to 100 kB. A rejected body counts as a webhook failure. When failure handling is set to **Allow the request**, the oversized prompt then proceeds uninspected. Raise the limit at each layer.

**Two consecutive messages have the same role.**
A turn is dropped entirely when all of its blocks are excluded. Remove any logic that expects `user` and `assistant` to alternate strictly.

**The system prompt or tool definitions are missing.**
They are never sent. The transcript covers the conversation up to the current model call: message text, tool calls with their results, extracted attachment text, and earlier turns. System prompts, tool definitions, Claude's hidden reasoning, and raw file bytes are excluded.

**An uploaded file shows up without its bytes.**
In a prompt frame, an `attachment` block gives `file_name`, `media_type`, `size_bytes`, and `text`. The `size_bytes` value refers to the original file, and `text` is content such as extracted document text, an audio transcript, or link metadata, when available. Only a file frame can hold a file's bytes. That frame is sent for files a file check covers, in organizations that have **Check files** on.